**`thinking` and `tool_use` blocks before a mid-stream fallback**

`thinking`, `tool_use` and other blocks that appear before the fallback should be omitted after a Claude Fable 5 classifier block mid-stream, that is, a safety block that arrives once output has started streaming. Each type causes its own failure if kept. A truncated `tool_use` block is unparseable JSON, and `thinking` blocks written by another model will break the next call.